**Claude Opus 4.8 or earlier: the route to Claude Fable 5.2**

Claude Opus 4.8 code reaches Claude Fable 5.2 through two sets of changes. Learn the ones specific to Claude Opus 4.8 first, then apply the Claude Opus 5 migration steps, treating `claude-opus-4-8` as the ID to replace. In Python:

```python
model = "claude-opus-4-8"  # Before
model = "claude-fable-5-2"  # After
```

Where the two sets differ, the Claude Opus 4.8 guidance takes precedence. Models earlier than Claude Opus 4.8 follow the same route with extra steps.